pipeline is the component of the Meerko plugin for Claude that reports where prospects stand. The Claude marketplace listing describes it this way: "See who's interested, booked and won, and what needs you." It uses the Meerko MCP (Model Context Protocol) server. Meerko itself is listed as an open-source outbound engine that finds B2B leads, emails them from the user's Gmail or Outlook, and sorts and answers replies.